**Auditing and removing telemetry destinations in TypeScript**

Seeing the telemetry destinations that an organization has takes a GET to /v1/organizations/telemetry_destinations, which responds with a `TelemetryDestinationsPageCursor`. Getting rid of one takes a DELETE to /v1/organizations/telemetry_destinations/{destination_id}, which responds with a `DeletedTelemetryDestination`. With the Anthropic TypeScript SDK, hand a params object to `client.organization.telemetryDestinations.list` for the first job and a destination ID to `client.organization.telemetryDestinations.delete` for the second.

```ts
const destinations = await client.organization.telemetryDestinations.list({ ...params });
const gone = await client.organization.telemetryDestinations.delete(destinationID);
```